A developer making a recipe-book assistant hoped to highlight just "180 degrees" in the PDF when someone asks about oven temperature. Instead the reference holds the whole sentence, and for a question about method it covers three sentences in a row. He wonders whether something is misconfigured.

This is how PDF citations work in the Claude API citations feature, which is supported on all current Claude models, including `claude-sonnet-5-5`. The PDF's text is automatically chunked into sentences. Claude can cite multiple sentences together in a single citation, but it will not cite text smaller than a sentence. The `cited_text` field of a `page_location` citation therefore holds at least one full sentence and sometimes several, never a lone phrase. His highlight design should allow for sentence-length or longer passages, shown alongside the citation's page numbers.